# How to send a first computer use request from Python

The computer use tool gives Claude screenshot, mouse and keyboard control of a desktop that your application hosts. On the Claude API, you turn it on with one entry in the `tools` array of a Messages API request: `{"type": "computer_toolset_20260801"}`. No beta header is required for this version. Claude Opus 4.7, Claude Opus 4.6, Claude Sonnet 4.6 and Claude Opus 4.5 are different: they support computer use only through `computer_20251124`, which does need a beta header.

**1. Declare the tools.** The text editor tool and the bash tool are the usual companions of computer use, so this Python SDK request to `claude-opus-5-6` lists all three:

```python
client = anthropic.Anthropic()

response = client.messages.create(
    model="claude-opus-5-6",
    max_tokens=1024,
    tools=[
        {"type": "computer_toolset_20260801"},
        {"type": "text_editor_20250728", "name": "str_replace_based_edit_tool"},
        {"type": "bash_20250124", "name": "bash"},
    ],
    messages=[{"role": "user", "content": "Save a picture of a cat to my desktop."}],
)
print(response)
```

**2. Inspect the response.** If `claude-opus-5-6` decides to act on the desktop, `stop_reason` is `tool_use`, and `content` holds one or more `tool_use` blocks. The toolset bundles individual actions called member tools. Each desktop block puts the member, such as `screenshot`, `left_click` or `type`, in `name` and is marked `"toolset_name": "computer"`.

**3. Run, reply, repeat.** Execute the requested actions in your environment, send the results back and call the API again. This cycle is the agent loop, and it proceeds with no input from the user. Another `stop_reason` of `tool_use` means another round. Once the task is finished, the model answers with text.